**Three ways Helm output can miss the expected result**

A gateway pod showing anything other than `2/2` under `READY`, `relay authenticated` lines that leave out your route names, or a single `at capacity` line in the tunnel client's log: any one of these means that the output of a Claude Enterprise MCP tunnel on Helm differs from what is expected. With none of them present, the install passes the connection checks of the Verify step for a forward proxy setup. Passing does not show that traffic goes through the proxy, since a tunnel client that connects directly to Anthropic passes too.